The team behind a property management tool reviews how Claude handles tenant letters. Claude goes back to the house style file again and again, and it has never once opened the file of seasonal notice templates. Both files are bundled in an Agent Skill, where `SKILL.md` holds the main instructions and Claude reads extra files only when it needs them.

Repeated reading of one file suggests that its content may belong in the main `SKILL.md`, so the team should consider moving the style rules there. The untouched file has two possible explanations: it might be unnecessary, or it might be poorly signaled in the main instructions. If seasonal notices never come up in real work, the templates can go. If they do come up, `SKILL.md` needs a clearer statement of what the file contains and when to open it.